Updating the owner baseline in anthropics/claude-plugins-community, the file that maps owner logins to GitHub account ids, takes a local run followed by a pull request. From the repo root, `MARKETPLACE_PATH` points at the marketplace file, `BASELINE_PATH` points at the baseline, and `MODE` is set to `refresh`:

```bash
MARKETPLACE_PATH=.claude-plugin/marketplace.json BASELINE_PATH=.github/owner-baseline.json MODE=refresh bash .github/actions/owner-liveness-sweep/scripts/sweep.sh
```

The changed baseline then goes into a PR. The script being invoked belongs to the `owner-liveness-sweep` action.